**Incremental transcripts from a browser microphone**

Getting incremental transcript updates from a browser microphone, without keeping a single long request open, can be done by sending short chunks one after another. Start at `5 seconds` per chunk, stay within `5-10 seconds`, and keep no more than `2-3` in flight, advises the Zoom plugin's Scribe runbook. A real live-audio product, or a feature that needs true continuous low-latency media, should move to `rtms`, since the chunked approach is not meant as the default production answer for live transcription. The runbook names the technique browser microphone pseudo-streaming, and it runs through Zoom Scribe's async fast-mode wrapper.